**What automated debugging with Claude replaces**

Automated debugging with Claude takes over a manual routine that has four parts. A developer hunts through CloudWatch logs for error messages, parses complex error details and stack traces, works out why the code behaves differently in production, and then fixes the issue and redeploys. The routine can be time-consuming, particularly when the clue is a cryptic line such as "The provided model identifier is invalid" buried in extensive log output.